**What a `POST` to a path ending in an ID does**

When a `POST` goes to a vault-related URL that ends in a resource ID, the Claude Managed Agents API (beta) treats it as an update. If the last segment is the ID of a vault, the container of Anthropic-managed credentials, the request is `POST /v1/vaults/{vault_id}` and the operation is UpdateVault. If the last segment identifies an individual secret, the request is `POST /v1/vaults/{vault_id}/credentials/{credential_id}` and the operation is UpdateCredential.